A `PostToolUse` hook in Claude Code may receive little or no output from a command containing `sleep`, and the cause is a change in version 2.1.349. From that release, on all providers, a command with a long `sleep` is run rather than blocked, then sent to the background once its timeout arrives or the user sends a message. Setting `CLAUDE_CODE_DISABLE_BACKGROUND_TASKS=1` keeps hooks from losing that output, at the cost of disabling every background task.